**Q: Which parts of the Claude Enterprise end-user rollout kit go to employees, and when?**

Four pieces of the kit on Claude Academy are written for all employees moving to unified Claude, where chat and Cowork become one experience:

- **Announcement template:** send it a few days before each group gets access.
- **"What's changing for you" page:** link it from the announcement.
- **Quick-start:** use it during the first week each group has access.
- **End-user FAQ:** link it from both the announcement and your intranet.

The timing of the announcement and the quick-start follows each group's access date, so a pilot group gets them before everyone else does. The kit doesn't apply to organizations using zero data retention for Claude Code, the HIPAA-ready configuration, or customer-managed encryption keys.